The onboarding script at a contract drafting product ends each setup stage by sending a "hello" prompt to Claude to confirm that the connection works. A developer is adapting it for a new customer who holds their own bucket and their own key, and the key attachment is scheduled for a later stage.

With Enterprise Frontier Safeguards (EFS) on Claude Platform, this customer's traffic goes through a linked workspace, which is a workspace tied to one customer's user profile. When that customer uses a key, no request should be sent through the workspace until the key is attached. Test requests are explicitly included in that rule, so the "hello" prompt counts.

The developer reorders the script. It attaches the bucket and the key through the Admin API first, and the connection check runs only after the key is attached.